# Find the flaw: four short snippets from Claude structured-output clients

Each snippet comes from a client that sends a raw JSON schema (plain JSON data, not a language type) so that Claude's structured outputs feature returns matching JSON.

**1. Ruby SDK**

```ruby
text = response.content.find { it.type == "text" }.text
plan = JSON.parse(text)[:plan_interest]
```

Both the comparison and the lookup use the wrong kind of key. A block's `type` is matched against the symbol `:text`, and the hash from `JSON.parse` is indexed with strings, so the field is `["plan_interest"]`. Writing the schema with symbol keys doesn't change that.

**2. Rust SDK**

```rust
let format = JSONOutputFormat::new(schema);
```

That capitalization belongs to the PHP SDK. The Rust type is `JsonOutputFormat`, and it joins the request through the builder:

```rust
let format = JsonOutputFormat::new(schema);
let params = MessageCreateParams::builder()
    .model(Model::ClaudeOpus5_6)
    .max_tokens(1024)
    .messages([MessageParam::user(prompt)])
    .output_config(OutputConfig::new().format(format))
    .build();
```

**3. PHP SDK, request side**

```php
outputConfig: JSONOutputFormat::with(schema: $schema),
```

One layer is missing. The format object is handed to `OutputConfig::with()` through `format:`, and both classes are imported from `Anthropic\Messages`:

```php
outputConfig: OutputConfig::with(format: JSONOutputFormat::with(schema: $schema)),
```

**4. PHP SDK, response side**

```php
$block = array_find($message->content, static fn ($b): bool => $b instanceof \Anthropic\Messages\TextBlock);
$data = json_decode($block->text, associative: true);
```

Nothing handles a response that lacks a text block. Appending a throw expression to the search stops the program with a clear message before decoding begins:

```php
$block = array_find($message->content, static fn ($b): bool => $b instanceof \Anthropic\Messages\TextBlock)
    ?? throw new \RuntimeException('Expected a text block in the response.');
```